Half-received tool calls are unsafe to act on when you stream strict tool use or structured outputs from Claude Sonnet 5.6. Suppose an agent has begun receiving a call and the stream then stops, possibly with an `error` event. The agent should throw that call away: it shouldn't run the tool, and it shouldn't return the call to the API. Silence alone isn't a failure, because the model's output comes in bigger chunks with gaps as long as 30 seconds, and short idle timeouts have to be lengthened. What marks a call as unfinished is a missing `content_block_stop` event.